**Why the runner's dependencies stay pinned**

Whatever the approved eval command executes during `/claude-api hillclimb` on a Claude-powered app does so with the user's standing permission. For that reason the dependencies of the runner should be held fixed, using a lockfile and `npm ci`, and the approval should name just the one command. The user should be told plainly what they are granting: the security boundary for the whole loop, which is the session allowlist entry for the eval runner.